# Legal-owns and legal-supports items compared

The workplan that the integration-management skill builds on `--init` assigns each post-closing M&A task one of two owner values. Legal-owns items are the legal team's own. Legal-supports items belong to another function, with legal reviewing or advising. The skill is in the corporate-legal plugin of Anthropic's claude-for-legal repository.

| Phase | Legal-owns | Legal-supports |
|---|---|---|
| Day 1 | Seven items | Employee communications (HR); benefits coverage confirmation (HR, with legal advising on COBRA and plan terms); customer letters (business) |
| Day 30 | Six items | Data migration privacy review (IT); real estate lease review for assignment provisions (facilities) |
| Day 90 | Five items | HR harmonization documentation (HR) |

On Day 1, four of legal's seven items are critical. Legal files the entity name change if the acquired company is being renamed, updates bank account signatories, executes IP assignments that were deferred from closing, and confirms the D&O tail policy is bound for the acquired entity's directors. The three high-priority items are telling the registered agent about the ownership change, moving domain names and social media accounts, and notifying the Secretary of State where state law calls for it.

At Day 30, one legal-owns item is critical: the first push on Required Consents (those named in the purchase agreement's schedule), which means contacting all counterparties and documenting it. Four are high priority, namely IP assignment recordal at the USPTO for patents and trademarks, trademark assignment recording, completed assignment analysis for tier 1 (Required Consent) and tier 2 (material, consent-required) contracts, and final confirmation of the insurance tail policy. Filing the copyright assignment is medium priority.